Food-truck vendors visit a PHP portal to ask about the weather at a pitch and to total lunch and dinner sales. The portal's code appends every function result to the conversation manually, and the bookkeeping keeps growing.

The PHP SDK's tool runner, in beta, manages that request/response cycle and the conversation state. Create an `Anthropic\Client`, then call `toolRunner` under `beta->messages` with named arguments. `$getWeather` and `$calculateSum` are `BetaRunnableTool` objects defined beforehand.

```php
use Anthropic\Client;
use Anthropic\Messages\Model;

$client = new Client();

$runner = $client->beta->messages->toolRunner(
    maxTokens: 1024,
    messages: [
        ['role' => 'user', 'content' => 'Weather in Portland, OR? And 410 + 365?'],
    ],
    model: Model::CLAUDE_OPUS_5_6,
    tools: [$getWeather, $calculateSum],
);

foreach ($runner as $message) {
    // handle each message from Claude
}
```

The `foreach` loop receives Claude's messages and ends when one arrives without a tool use.